**Q: How can I tell that a run failed because of a bad model choice? I've been catching `'invalid_request'`, which is too vague to act on.**

A specific value exists for that case. Version 0.3.144 of the Claude Agent SDK for TypeScript made assistant messages and `StopFailure` hooks report `error: 'model_not_found'` when the selected model doesn't exist or isn't available. Earlier versions reported the generic `'invalid_request'` in that situation.

On 0.3.144 or later, check for the new value:

```ts
error === 'model_not_found'
```

One value covers both conditions, a nonexistent model and an unavailable one. A handler that matches only `'invalid_request'` no longer catches a missing or unavailable model.